Dev, a freelance web developer, wants to send Claude Code a message from Telegram while he is out. He has set aside a weekend to write a bot and the glue code that would carry messages into his session.

He can skip the build. Claude Code has channels, which are MCP servers that push outside events such as chat messages into a session, and several come ready-made. The research preview includes four: Telegram, Discord, iMessage and fakechat. Dev can use the Telegram one, and a teammate who lives in Discord can use that one.

Writing a custom channel remains an option for other sources, such as a webhook from a CI system. Channels as a whole are in research preview, and Team and Enterprise organizations must explicitly enable them.